**I've used a few connectors in Claude already. Before I add Cloudinary's, I'd like to know what it offers for finding assets and for linking them to each other.**

For finding assets, the Cloudinary connector's Claude marketplace listing names two tools, `search-assets` and `visual-search-assets`. Folder search is handled by a separate tool, `search-folders`. For links between assets, which the tool names call relations, there is a pair: `create-asset-relations` and `delete-asset-relations`. The listing gives the names of these tools without describing their inputs, and all of them are among the 22 tools that it lists for the connector.